**Who signs the assertions in Enterprise Managed Auth? I'm worried I'll need two different token exchanges depending on where they come from.**

One exchange covers both cases. In Enterprise Managed Auth for Claude connectors (Team and Enterprise plans), each customer workspace trusts one or more issuers of identity assertions, the signed JWTs that Claude trades for access tokens. A workspace here means the customer's tenant in your product.

Every issuer is one of two kinds. An identity provider-issued assertion is issued and signed by the customer's identity provider, and a Claude-issued assertion is issued and signed by Claude. The token format is the same for both kinds, and so is the exchange at your token endpoint. Because a workspace can trust more than one issuer, plan for several registered issuers per workspace.